When a team tunes a Claude app over several eval rounds and keeps whichever candidate scores best on one split, that split has been used to make choices. Its scores should not be reported as the final result, and a drop is expected when moving from train to holdout data. The reported figure belongs to confirm runs registered ahead of time. Whatever name the deciding split carries, including "test", its role makes it a selection set and not a holdout.